"We gained nicely on the cases we studied and nothing on the rest. Why?" The question comes from an engineer tuning a Claude-powered subtitle translator against a fixed eval.

The first thing to check is how the studied cases were chosen. In eval hill-climbing, *train* is the set whose transcripts the analyzer reads to propose changes, and *test* is the set it never opens. A healthy train gain alongside a flat test score is the signature of a train slice selected for low baseline scores. The analyzer saw only pathological cases and tuned for the tail, and those cases regress toward the mean when re-run anyway. The result that counts is the test-set change from the starting point, and here that is flat. The split should have been drawn at random, stratified by `tags[0]`, without reference to baseline score.